# Questions new users ask about Managed Agents sessions in Go

These answers use the Anthropic Go SDK (`github.com/anthropics/anthropic-sdk-go/v2`), where Claude Managed Agents calls live under `client.Beta`. A *session* runs an existing agent in an *environment*, and a *resource* is something attached to a session, such as an uploaded file.

**I forgot to include a file when I created the session. Do I have to start over?**
No. A session's files can change after creation. The `client.Beta.Sessions.Resources` namespace offers `Add` to attach another file, `List` to show what is attached and `Delete` to detach one item.

**What does attaching look like?**
Upload the file first with `client.Beta.Files.Upload`, then hand its ID to `Add`:

```go
resource, err := client.Beta.Sessions.Resources.Add(ctx, session.ID, anthropic.BetaSessionResourceAddParams{
    BetaManagedAgentsFileResourceParams: anthropic.BetaManagedAgentsFileResourceParams{
        FileID: file.ID,
    },
})
if err != nil {
    panic(err)
}
```

`resource.ID` is a new identifier that belongs to the resource itself and looks like `sesrsc_01ABC...`.

**How can I confirm that the attachment is there?**
List the session's resources. The entries arrive in the `Data` field, each with an `ID` and a `Type`:

```go
listed, err := client.Beta.Sessions.Resources.List(ctx, session.ID, anthropic.BetaSessionResourceListParams{})
if err != nil {
    panic(err)
}
for _, entry := range listed.Data {
    fmt.Println(entry.ID, entry.Type)
}
```

**This session is still working, but we want to retire its environment. Will that interrupt it?**
Archiving will not. After `client.Beta.Environments.Archive` the environment is read-only, and existing sessions carry on. The other way to retire an environment, `client.Beta.Environments.Delete`, is unavailable in this situation, since it works only when no sessions reference the environment.